**Q: In a Cowork task, I got asked to confirm before a plugin file was sent, with a mention of possible keys in it. Is this new, and does regular chat do it too?**

It arrived with the Claude Code 2.1.323 release of November 12, 2026, and it covers both. That release changed claude.ai chats and Cowork tasks to check a plugin file for secret keys before sending it, and to ask first if the file may hold one. The prompt means the check found something that might be a secret key, not that it definitely is one, so look at the file before you answer.